Something in a library chatbot's catalog lookup is misbehaving, and print statements scattered through the helper functions haven't revealed what. The developer has never looked at the JSON that actually leaves the server. With the Claude Messages API, a tool loop (Claude asks for a function to be run, and the code sends the output back) comes down to two request bodies and two response bodies. Reading them is worthwhile in two cases: when calling the Claude API without an SDK, and when debugging what your code sends. The developer captures all four and checks them field by field. The first response should show `stop_reason: "tool_use"`. The second request should repeat `model`, `max_tokens`, `tools` and the question, return the assistant content including the `thinking` block, and carry a `tool_result` whose `tool_use_id` equals the call's `id`.